Settings in a Claude API application sometimes stay at whatever was chosen on the first day, with no test showing they fit the task. To surface that, a cost review reading the request code asks which model is called, what `effort` level it runs at, and whether anyone ever tried alternatives for either against an eval. These questions form the model-and-effort entry of a cost profile estimated from code.